**Q: I already have `claude` installed separately and it runs fine in my terminal. The VS Code extension still complains that the Claude Code program for this computer could not be found. Can I make the extension use my install instead of fiddling with extension packages?**

Yes. Set the extension's `claudeCode.claudeProcessWrapper` setting to your separately installed `claude` binary. The error means the Claude Code VS Code extension found no bundled Claude Code program built for your computer, and this setting is an alternative to both usual fixes. Those fixes are installing the package for the platform the message names (when the message says which build the extension holds) and reinstalling the extension from the Extensions view (when it doesn't). The setting works in either case.